**The pause after input selection**

The pause after input selection is a hard stop in building an eval for a Claude-powered app. Work does not move on until the app's owner has looked at the proposed inputs and said yes. A qualified answer keeps the pause in place: the reservation gets fixed and the revised set is shown again. This approval is what lets the owner trust the final number. Skipping it produces an eval that is technically runnable and practically ignored.